**Q: I run Claude Code straight against the Anthropic API with telemetry turned off. Which classifier does auto mode use, and can I decline the server one?**

In that setup, auto mode uses the server-side classifier by default. Auto mode is a Claude Code permission mode that relies on a classifier, and Claude Code 2.1.282 (September 24, 2026) changed its default for a specific combination: a direct Anthropic API connection with telemetry off. To opt out, set the environment variable `CLAUDE_CODE_AUTO_MODE_SERVER` to `0`:

```
CLAUDE_CODE_AUTO_MODE_SERVER=0 claude
```

The 2.1.282 change described that combination of direct API connection and disabled telemetry only.